On claude.ai, a jewelry maker types, "Make me a short video of this necklace for my shop." She has QuickDesign connected but no terminal open.

The quickdesign skill sets out three steps for Claude here. It should confirm what she wants, then tell her that generation is currently CLI-only and that Phase 2 of QuickDesign's MCP rollout will bring it, and finally offer alternatives. The first alternative is to install the QuickDesign CLI and run it locally:

```bash
npm install -g @quickdesign/cli
quickdesign init
```

The second is to open a Claude Code session if she has it. The third is to wait for Phase 2 if she prefers to keep using claude.ai. The reason is that anything touching user credits, including image and video generation, is not yet available through the MCP connector.